A buyer may choose a different supplier bid from the one the `supplier-quote-request` skill suggested, and Anthropic's claude-for-manufacturing plugin keeps that disagreement visible afterwards. Its selection record, written when the buyer states a decision, stores the skill's suggestion as well as the outcome. Two required fields do this work: the boolean `follows_recommendation`, and the list `recommended_bid_refs`, which names the bids the skill recommended. If the skill recommended nothing, that list is left empty.